**What passed and what failed when grading RAG answers**

Extra detail did not cost an answer its passing grade, and neither did rephrasing, as long as the reference answer was not contradicted. Missing the critical specifics did: one response was marked false because it substituted generic testing advice, such as keeping test cases in spreadsheets or JSON files, for the concrete steps the reference named. Those verdicts were issued by Claude 3.5 Sonnet, grading answers written by Claude 3 Haiku, while acting as the end-to-end LLM judge in the recorded run of the Claude Cookbook's retrieval augmented generation (RAG) guide, published July 2, 2024.